A developer choosing an Opus model today will find Claude Opus 5.6 as the current one and an older, still usable model marked Active (legacy). The legacy model, first released on July 24, 2026, is Claude Opus 5, identified on the Claude API as `claude-opus-5`. Applications can keep using it, although Anthropic suggests considering a move to Claude Opus 5.6.